Dmitri writes the parser that turns his company's Claude activity records into readable log lines. His first draft labels every blocking or unblocking of a desktop extension as a change to his organization's approved list, and a reviewer has flagged that as wrong.

The reviewer is right, because the Compliance API's activity feed (`GET /v1/compliance/activities`) treats the global blocklist separately from an organization's allowlist. `desktop_extension_blocklisted` records that a desktop extension was added to the global blocklist, and `desktop_extension_unblocked` records that it was removed from the global blocklist. Each carries the DXT extension ID in `extension_id`.

Dmitri should label these two types as global blocklist events. Changes to an organization's own allowlist arrive under other types, `desktop_extension_allowlisted` and `desktop_extension_removed_from_allowlist`.